`platform_webhook_endpoint_created` is the Claude Compliance API activity for the creation of a webhook endpoint, returned by `GET /v1/compliance/activities`. Although the object has a `url` string field, that field is always empty, because the destination URL of the endpoint is not recorded. Identify the endpoint with `webhook_endpoint_id`, its tagged ID.

```json
{
  "type": "platform_webhook_endpoint_created",
  "url": "",
  "webhook_endpoint_id": "wep_01HX..."
}
```